**What were Haiku, Sonnet and Opus priced at in August 2026? I'm trying to reproduce the numbers in Claude Academy's model-selection lesson.**

The eval in that lesson ran in August 2026 and used the rates listed at the time. Each rate is per million tokens, with input and output billed separately:

| Model | Input | Output |
|---|---|---|
| Claude Haiku 4.5 | $1 | $5 |
| Claude Sonnet 5 | $2 | $10 |
| Claude Opus 5 | $5 | $25 |

Use these figures only to follow the lesson's arithmetic. They describe what was listed in August 2026, and Claude's pricing page has the rates that apply today. For a cost estimate of your own workload, take the input and output rates for your model from that page.